**`ANTHROPIC_GOOGLE_CLOUD_LOCATION`**

`ANTHROPIC_GOOGLE_CLOUD_LOCATION` holds the location setting for the Claude Models on Google Cloud (Anthropic managed) client, one of the values from which the base URL is derived. Its default is `global`, and it should stay at `global`. The setting is separate from where inference runs, so it isn't the control for geography. A developer who wants US-only inference sets `inference_geo: "us"` on each request.